When changing or filtering by the state of a TestDino exploratory testing session, the safest value to send is the canonical one written in lowercase. That advice comes from the TestDino plugin's testdino-sessions skill. The display form is not rejected, since both display and canonical forms are accepted. The parameter this guidance applies to is `state` in TestDino's session tools.